**`Files.GetMetadata` and `Files.Download` (Anthropic Go SDK, beta)**

`client.Beta.Files.GetMetadata` in the Anthropic Go SDK calls GET /v1/files/{file_id} and returns `*anthropic.BetaFileMetadata`, the file's metadata. `client.Beta.Files.Download` is the method for the content: it calls GET /v1/files/{file_id}/content and returns a raw `*http.Response` instead of an SDK type. Both belong to the beta Files API and take the context, the file ID string and a params struct.

```go
client.Beta.Files.GetMetadata(ctx context.Context, fileID string, query anthropic.BetaFileGetMetadataParams) (*anthropic.BetaFileMetadata, error)
client.Beta.Files.Download(ctx context.Context, fileID string, query anthropic.BetaFileDownloadParams) (*http.Response, error)
```